Violations mapped to MITRE ATT&CK, the OWASP LLM Top 10, and further frameworks are what Reco surfaces for Claude Enterprise organizations. The detections behind them cover permission escalations, unauthorized access, and Model Context Protocol (MCP) server abuse. Reco draws on two kinds of input from the Claude Compliance API, activity logs and conversation data, to watch for identity anomalies, posture risks, and AI security threats.